**New to this. Am I free to put any Claude model I like in the backup list?**

No, there are rules. In server-side fallback, a Claude API beta, each model in `fallbacks` has to be a permitted fallback model of the model you requested. It also has to differ from the requested model and from the other entries. That comparison happens after aliases resolve, so two names for one model count as a duplicate.

The API also validates up front. Before the first model runs, it resolves the settings and checks that the request would be valid if sent directly to every named model. For example, a request with forced tool use, where you require a tool call, needs each listed model to accept forced tool use.